**Q: In Kotlin, I assume the PKCE challenge for Zoom gets encoded with the same Base64 flags as the verifier. Correct?**

Yes. In the Android example from the Zoom plugin's PKCE (Proof Key for Code Exchange) guide, the verifier, which is the random string the app keeps, and the challenge, which is derived from it, both use `Base64.URL_SAFE or Base64.NO_WRAP or Base64.NO_PADDING`. For the challenge, `verifier.toByteArray()` is first hashed with `MessageDigest.getInstance("SHA-256")`. The `generatePKCE()` function hands both values back as a `Pair<String, String>`, verifier first:

```kotlin
fun generatePKCE(): Pair<String, String> {
    val bytes = ByteArray(32)
    SecureRandom().nextBytes(bytes)
    val verifier = Base64.encodeToString(bytes,
        Base64.URL_SAFE or Base64.NO_WRAP or Base64.NO_PADDING)

    val digest = MessageDigest.getInstance("SHA-256")
    val hash = digest.digest(verifier.toByteArray())
    val challenge = Base64.encodeToString(hash,
        Base64.URL_SAFE or Base64.NO_WRAP or Base64.NO_PADDING)

    return Pair(verifier, challenge)
}
```